**Q: I'm annotating types in our TypeScript service. What do the plain `usage` and `cost` analytics calls return, and which URLs do they hit?**

In the Anthropic TypeScript SDK these are beta methods on `client.beta.organization.analytics`. Calling `usage.list` sends GET /v1/organizations/analytics/usage and produces a `BetaAnalyticsUsageItemsReportPageCursor`. Calling `cost.list` sends GET /v1/organizations/analytics/cost and produces a `BetaAnalyticsCostItemsReportPageCursor`.

```ts
const usage = await client.beta.organization.analytics.usage.list({ ...params });
const cost = await client.beta.organization.analytics.cost.list({ ...params });
```

Similar names exist nearby: `usageReport`, `costReport`, `userUsageReport` and `userCostReport` are separate sub-resources, each with a different path and return type, so the two types above apply only to `usage` and `cost`.